**Command Palette and Focus Input for Claude Code in VS Code**

The VS Code Command Palette runs most Claude Code extension commands by name. Open it with `Cmd+Shift+P` on Mac or `Ctrl+Shift+P` on Windows and Linux, then type "Claude Code". The **Focus Input** command matters when a keyboard shortcut requires Claude to be focused: run it from the editor to move focus to the prompt box, and press the shortcut afterward.